Converting a Bitmap to a BitmapSource is a step specific to WPF apps on the Zoom Video SDK for Windows, and for it the video-sdk/windows skill in the partner-built Zoom plugin names `Freeze()` and Dispatcher. A WinForms app has a different list. Its production concerns, per the skill, are thread safety and `IDisposable`, and the C++/CLI wrapper patterns it should draw on are `gcroot`, Finalizer and `LockBits`.